What a platform knows about a customer (account status, country, kind of entity, hashed email and name, onboarding time, its own reference) can be supplied when it creates a Claude API user profile. The matching fields, `account_status`, `country`, `entity_type`, `email_hash`, `name_hash`, `onboarded_at` and `reference_id`, may each be omitted, and they sit inside the `external_user_details` object of `POST /v1/user_profiles`. A request sent with the legacy `user-profiles-2026-03-24` or `user-profiles-2026-08-18` beta header cannot use that object and sends top-level `external_id` in its place, plus `external_user_onboarded_at` under the second of those headers.